A freelance developer bills a landscaping company each month for its quote generator, which runs on the Claude API with Claude Sonnet 5.6. The client counts the words in a few quotes and says the invoice looks inflated, since each quote is only a paragraph long.

The gap comes from thinking, the reasoning Claude does before it writes an answer. Claude 5 and later models, Claude Sonnet 5.6 among them, think by default, and that thinking is billed as output. The output token count covers the full thinking, but the response shows only a summary of it or nothing at all.

To explain the invoice, the developer reads this field on each response:

```text
usage.output_tokens_details.thinking_tokens
```

The field gives the share of output tokens that went to thinking, which is the part the client never saw on the page.